A spreadsheet-cleanup service offers a trial plan and a paid plan. The plan on the whiteboard starts every agent job unlimited, attaches a spending limit once the account lookup says "trial", and lifts or restores the limit as customers switch plans.

Session budgets in Claude Managed Agents break that design in two places. A session budget is an optional hard spend ceiling, and it is create-only: the `budget` field goes in the call that creates the session, and adding one to a session created without it returns a 400. The account lookup has to run before the session is created.

Removal is also one-way. Once a budget is removed, that session can never have one again. For a customer who upgrades mid-job and might downgrade later, the service should change the cap, higher or lower, keeping it strictly greater than the list cost already consumed.